The Privacy Currency Watch file in Anthropic's privacy-legal plugin (claude-for-legal repository) carries its own staleness check. If the last-verified date at the top is more than 90 days old, the file is to be treated as stale and each entry verified before it is relied on. The file gives its reasoning this way: "A stale watch list is worse than no watch list — it looks current while being wrong." Anyone who updates an entry is also to update the last-verified date.